**Test plan for a Claude text editor tool handler**

*Scope.* These tests exercise the application code that executes calls from Claude's text editor tool, `str_replace_based_edit_tool`. Each test passes a tool call's `input` to the handler and inspects the files and the returned result. The tool reaches the local filesystem, so the protective tests matter as much as the functional ones.

*Group A: every command is routed.*
- `view` on an existing file returns its contents.
- `str_replace` changes the targeted text.
- `create` produces a new file.
- `insert` places text at the requested location.

*Group B: replacements are unique.* A `str_replace` should alter a file only when `old_str`, the text to replace, matches exactly one location.
- One match: the edit is applied.
- Three matches: the file stays as it was, and the `tool_result` carries `"is_error": true` with a message such as "Error: Found 3 matches for replacement text. Please provide more context to make a unique match."
- Zero matches: an error such as "Error: No match found for replacement. Please check your text and try again."

*Group C: security measures hold.*
- A `path` that attempts directory traversal, climbing out of the folder the application allows, is rejected by path validation.
- A write that fails the permissions check is refused.
- Invalid inputs are caught by validation before they cause unintended changes.

*Group D: mistakes are recoverable.*
- A backup exists before a change is made.
- An edit to an important file never proceeds without one.
- The backup functionality in the file helper functions can bring back the earlier contents.

*Exit criterion.* Every failure case is handled gracefully, with an error message returned to Claude in the `tool_result`.